What should the components of an MCP tunnel be allowed to talk to? On Claude Platform (research preview), cloudflared and the proxy should reach nothing beyond the destinations that the tunnel network requirements list, a boundary drawn with host firewall rules on Compose or NetworkPolicy on Kubernetes. The proxy also needs protection from server-side request forgery (SSRF). Its main safeguard there is a set of CIDR ranges kept as small as possible while still covering the MCP servers, configured in `upstream.allowed_ips`.